A backend engineer at an insurance firm has heard that Claude 3.7 Sonnet can spend fewer output tokens when it calls her functions. She wants to know exactly what to switch on.

The feature is token-efficient tool use, which Anthropic announced on March 13, 2025. To enable it, developers added this beta header to a tool use request with Claude 3.7 Sonnet:

```
token-efficient-tools-2025-02-19
```

Anyone working through the SDK also had to use the beta SDK with:

```
anthropic.beta.messages
```

At announcement, token-efficient tool use was in beta on the Anthropic API, Amazon Bedrock and Google Cloud's Vertex AI, so her team could try it on any of those three platforms. Anthropic said it reduced output token consumption by up to 70%, with early users averaging a 14% reduction.